**My deployment shows `paused`. Will rerunning `terraform apply` start it again?**

It won't, since the Anthropic Terraform provider doesn't resume paused deployments. The API pauses an `anthropic_beta_deployment` when one of its runs hits a failure that a retry can't solve. A typical cause is that the deployment's environment or vault was archived or deleted.

Start by reading `paused_reason`, which explains why the pause happened. The `status` attribute showing `paused` is read-only, so you can't flip it by setting a value in your configuration. Recovery takes two steps in order: repair whatever caused the failure, and then unpause the deployment yourself.